**I'm new to the QuickDesign skill. Before it spends credits it prints a long plan. Wouldn't that be shown as a multiple-choice picker, since it's a confirmation step?**

It wouldn't, and the choice is deliberate. In the QuickDesign skill, part of the quickdesign plugin in the anthropics/claude-plugins-community repository, that plan is Gate 1: a plan summary that Claude emits before any paid generation, covering items such as type, model, references, style, script and estimated cost. The skill's confirmation rules tell Claude not to put the plan summary itself into `AskUserQuestion`, the clickable picker tool. They call Gate 1 "intentionally a long structured prose dump", because the user needs to see all parameters at once. A picker would show only a 4-option subset of them.